dataroom-watcher is a scheduled agent in the M&A module of Anthropic's Corporate Counsel Plugin (`corporate-legal`), in the claude-for-legal repository. Its default cadence is weekly. The agent monitors the virtual data room (VDR) for newly uploaded documents, flags any uploads that match high-priority categories, and runs closing checklist status. Unlike the plugin's commands, it runs on a schedule, without the user invoking it.